**Tools for commands, code and files in the Claude Messages API**

A coding agent needs to execute things, change files and remember what it learned. The Messages API has a separate tool for each need.

The bash tool lets Claude request shell commands. They run in a bash session that keeps its state from one command to the next. The code execution tool lets Claude run Python and Bash code in a sandboxed container. For file work, the text editor tool is an Anthropic-defined tool through which Claude views, creates and edits text files.

Information that must outlast a conversation belongs to the memory tool. Claude writes to and reads from a directory of memory files, so a later conversation can use what an earlier one stored. A developer who adopts the SDK's memory tool helpers provides only the storage, since the helpers take care of the tool's interface and its tool-use loop.

Consider an agent asked to fix a failing build. It might inspect a file with the text editor tool, run commands through the bash tool, and save a note about the project's conventions in memory. If one of its tools is slow, async tools allow the application to respond to that call immediately and deliver the result later while Claude continues with other work.

Such an agent can run for a long time, and two more Messages API features help there. Message threads transmit only the new messages with each request, which shortens time to first token, especially once the conversation is long. Resumable Messages uses a resumption token to continue a long response from where it stopped.